Two jobs come before receiving shared-screen frames with the Zoom Meeting SDK for Windows: starting raw recording and finding who is sharing. Raw recording begins with `StartRawRecording()`, a method of `IMeetingRecordingController`. The list of sharing users comes from `GetViewableSharingUserList()`, which belongs to `IMeetingShareController`. In the Zoom plugin's screen share example, an app obtains those controllers by calling `GetMeetingRecordingController()` and `GetMeetingShareController()`, both on `IMeetingService`.

```cpp
SDKError err = g_recordController->StartRawRecording();
IList<unsigned int>* sharingUsers = g_shareController->GetViewableSharingUserList();
```